Mei Lin is helping run a workshop table, and a participant shows her an agent's incident summary and asks whether it found the real signal. Every graph in the exercise looks believable, so she needs to know where the planted clues are.

In the SRE / Incident Response Agent breakout of Anthropic's agent-sdk-workshop repository, two clues matter here. The mock alerts include the timeline "deploy at 11:42 → error spike at 12:03". Separately, `query_metrics` generates plausible time-series data and carries a deliberate anomaly in `checkout/error_rate`.

That gives Mei Lin a direct check. She reads the summary for the 11:42 deploy, the 12:03 spike, and the anomaly in the checkout service's error rate. A summary that never links the spike to the earlier deploy has missed what the data was built to reveal.